A readiness check stuck at `degraded`, or turns that all fail, can mean that a self-hosted Claude Managed Agents server on Docker Compose is sending its Claude API calls to its own address. Rerunning the stack from a clean terminal fixes it:

```bash
docker compose up -d
```

"Clean" here means one particular variable is absent. The loop arises when `docker compose up` ran in a shell where `ANTHROPIC_BASE_URL` was `http://127.0.0.1:8400`, so Compose commands belong in a separate terminal from the one configured for the `ant` CLI.